Your security requirements decide how Claude Code should prove its identity to Microsoft Foundry. If a portal-issued key suits you, store it in `ANTHROPIC_FOUNDRY_API_KEY`. If you would rather store no key at all, let Claude Code obtain Microsoft Entra ID tokens through the Azure SDK default credential chain. If some other process already fetches an Entra ID access token, hand it over in `ANTHROPIC_FOUNDRY_AUTH_TOKEN`. These are the three supported methods: API key, Microsoft Entra ID and bearer token.